The `knowledge` tool category in the freeform breakout of Anthropic's Agent SDK workshop reads `knowledge_base.json`, `documents.json`, or both, from the breakout's data directory. Either file is a JSON array of objects, and every object has an `id`, a `title`, a `body` and a `tags` array of strings:

```json
[{"id": "...", "title": "...", "body": "...", "tags": ["..."]}]
```